**Requested model versus actual model for a Claude Code subagent**

The alias in the `Agent` tool's `tool_input.model` is a request, and `availableModels` or some other override can put the subagent on a different model. A PostToolUse hook can check the outcome in `tool_response`. For a foreground run whose status is `completed`, the reported value is the starting model. For a background run whose status is `async_launched`, it is whichever model was active at the move to the background, including any earlier swap. The field that reports this is `resolvedModel`.

```json
"status": "async_launched",
"resolvedModel": "claude-haiku-4-5"
```